A grocery chain's assistant handles standalone questions well. The analyst who reads transcripts notices it stumbles when a shopper says "add the second one," or when a dietary constraint stated in a previous session should shape the suggestions. She needs to know how to test for that.

In Anthropic's guide to the anatomy of effective commerce agents (September 2026), these are context-dependent requests, one of five types of eval cases. The type covers references to what is on screen, constraints carried over from earlier turns, and writes against an existing cart. Evaluating memory, the stored facts about a user that survive a session, falls into the same bucket.

For memory the guide names three checks: that memories were extracted, that they were retrieved, and that they changed the answer. Her dietary case should confirm all three, ending with suggestions that reflect the constraint.